To decide when a conversion is finished, the developer of a warehouse label-printing tool counts how many times he has run it and settles on "twice is enough." He is moving self-hosted Claude Managed Agents on Google Kubernetes Engine (GKE) from Agent Sandbox `v1alpha1` to `v1beta1`, and the real signal is in the output.

The conversion is a loop that sends this empty patch to every sandbox, claim, template and warm pool in the cluster:

```bash
kubectl -n "$namespace" patch "$type" "$name" --type=merge -p '{}'
```

All objects are stored as `v1beta1` when each output line ends in `patched (no change)`. Until then, he fixes whatever caused a refused patch and reruns the loop. He also holds off on patching `storedVersions` on the custom resource definitions, since Kubernetes doesn't check that the re-store finished, and a missed object can't be read or deleted after `v1alpha1` is gone.